Developers who want to experiment with new Claude API functionality, and give early feedback on it, use beta features. In the Anthropic Python SDK, most of them, though not all, are reached through one property of the client, named `beta`. An ordinary message call is `client.messages.create(...)`, and the beta form inserts that property. You still name the feature you want by listing its beta header in `betas`, as this request does for context editing.

```python
response = client.beta.messages.create(
    model="claude-opus-5-6",
    max_tokens=1024,
    messages=[{"role": "user", "content": "Summarize our plan."}],
    betas=["context-management-2025-06-27"],
)
```